**`example.com/blog` as a `web_search` domain**

`web_search` is the one web tool in Claude Managed Agents (beta header `managed-agents-2026-04-01`) whose listed domains may end in a path; `web_fetch` domains may not. This Python entry is accepted in form:

```python
{"name": "web_search", "allowed_domains": ["example.com/blog"]}
```

Spaces, `?`, `#` and the characters `$ , | ^ !` are forbidden in the path. Plain hostnames remain the preferred choice, because the search provider matches a path suffix as a URL pattern and not as a strict host rule.